**Q: A teammate says limits and hedged requests are free insurance against slow Claude API tasks. True?**

Neither is free, and they charge you in different ways. A limit stops a task that runs long, and a stop that fires costs an answer. A hedged request launches a second attempt when a task reaches a deadline, which adds that second attempt's cost for each task that gets there.

How much you pay therefore depends on how many tasks hit the threshold. For a limit, counting on recorded runs shows how often it would fire. Match the tool to the cause too: limits address long work, while hedges address variance.